# Self-Test: Editing Claude Messages API Request Bodies by Hand

Each question concerns raw JSON sent with cURL to the Claude Messages API. Two features are involved: prompt caching, which is requested with `cache_control`, and tool use, in which Claude asks the caller to run a function listed in `tools`.

**1. A long style guide is shared by every request, and each user asks something short about it. Where does each part go in Anthropic's caching example layout?**
The long shared text goes in `system`, an array containing one block: `{"type": "text", "text": "<large shared prompt...>", "cache_control": {"type": "ephemeral"}}`. The short question is a user turn in `messages` with no marker, like "Summarize the key points" in that example.

**2. A script author would rather not decide which block gets the marker. What edit hands over that choice?**
Writing `"cache_control"` at the top level of the request body does it. The API then auto-places the marker on the last block that can be cached.

**3. The request has been sent with `cache_control`. What confirms that it hits the cache?**
The response's `usage.cache_read_input_tokens` and `usage.cache_creation_input_tokens` fields report cache activity, so those are the values to check.

**4. Claude has called `get_weather`, and the script is ready to return "72°F and sunny". In Anthropic's tool-use example, which top-level fields differ from the first request?**
Only `messages` differs. It gains the assistant turn containing the call and the turn containing the tool result. The `model` is still `claude-opus-5-6`, `max_tokens` is still 16000, and the `tools` definition is sent again in full.